For redundancy, an airline's crew-scheduling team runs its tunnel stack on three Kubernetes pods in one cluster and two standby hosts elsewhere. Everything came up fine, yet days later one instance was refused when it tried to reconnect.

An MCP tunnel in Claude Enterprise accepts 4 tunnel clients at a time, and each pod or host running the tunnel stack is one client. This team has five. Going above 4 doesn't always show up immediately: a tunnel client can connect at first and then be turned away at a later reconnection, which matches what they saw.

Dropping to four is still too many for steady operation. Run 3 tunnel clients at most, totaled across all clusters and hosts, because a change can add one. The team should cut its five pods and hosts to three for that tunnel.